**Q: With Claude's advisor tool, I assumed the smarter advisor model could take over and click through a tricky screen itself when my cheaper model gets stuck. Is that how it works?**

No. In the Claude API's advisor tool (beta), an executor model such as Claude Sonnet 4.6 runs the agent loop and can consult a higher-intelligence advisor model such as Claude Opus 4.7 mid-generation. The advisor runs without tools and without context management. It cannot click or browse on your behalf, and the only thing it returns is text advice, such as a plan or a course correction. The executor receives that text and carries on with the loop. Anthropic's May 13, 2026 guide to computer and browser use flags this as one of the non-obvious things to know about the advisor.